Which version of a company policy should an HR investigation collect? The one that was in effect when the alleged conduct took place, and this applies to the harassment policy, the code of conduct and the reporting procedures. The same point in time governs the org chart and reporting relationships. Both requirements appear in the HR sources checklist for harassment, discrimination and retaliation matters, a template in the internal-investigation skill of the employment-legal plugin that Anthropic publishes in its claude-for-legal repository.